# Design note: Windows devices under the Locked down profile of Claude Desktop on 3P

**Context.** The Locked down security profile is the most restrictive example configuration for Claude Desktop on third-party (3P). It limits the app's own traffic to a short list of destinations. Three behaviors on Windows remain after the profile's keys are applied, and each one needs a separate decision from the administrator.

**1. Revocation checks with DigiCert.** Claude Desktop has Windows ask DigiCert whether the certificates that signed the app have been revoked.

*Options:* allow the requests, or block them. When blocking, the firewall should reject them immediately. The app continues to run, without the check.

**2. Windows Error Reporting.** When the app crashes or stops responding on a device where Windows sends optional diagnostic data, Windows can upload a dump of the app's memory to Microsoft. Conversation text or a credential can be inside that dump.

*Prevention:* exclude the app from Windows Error Reporting, which stops the upload.

**3. Shell commands in Code sessions.** On Windows, Code sessions run shell commands unsandboxed. Such a command can reach any host that the network allows.

*Prevention:* turn off Code on those devices.

**Platform scope.**

| Behavior | Where it applies |
| - | - |
| DigiCert check | Windows |
| Memory dump to Microsoft | Devices where Windows sends optional diagnostic data |
| Unsandboxed shell commands | Windows, and Linux without Claude Code's sandbox dependencies |

The third row extends beyond Windows, so a mixed fleet needs the same decision about Code for any Linux device that is missing those sandbox dependencies.